A logistics company has installed the Claude Platform MCP tunnel stack on Kubernetes with the Anthropic Helm chart, so that Claude can reach an internal shipment-tracking server. The install succeeded, but nobody has yet seen a request travel from Anthropic into the cluster.

MCP tunnels on Claude Platform are in research preview, and a deployment is verified end to end from Anthropic's side. The engineer uses this URL in a Managed Agent session or a Messages API request:

```
https://<route>.<your-tunnel-domain>/<path>
```

Here `<route>` is one of the keys under `gateway.config.routes` in the chart's `values.yaml`, and `<path>` is whatever path the upstream MCP server serves at. A team testing first with the sample `hello-mcp` server, routed as `echo: http://hello-mcp:9000`, would use `https://echo.<your-tunnel-domain>/mcp`.